When an in-house lawyer set up his team's AI governance tooling, the company used AI only for marketing copy. Now HR proposes an AI hiring tool, and he wonders whether the list of laws he recorded back then still fits.

The aia-generation skill in the AI Governance plugin of Anthropic's claude-for-legal repository checks this first in Step 3, regulatory classification, through a "footprint freshness" pre-check. The `## Regulatory footprint` is the list of regimes captured at cold-start, the plugin's first-run interview. Claude compares it with the use case's affected population and decision type. If the use case adds one the footprint doesn't contemplate, such as children, EU data subjects, hiring or creditworthiness, Claude re-derives the applicable regimes from the company's operating jurisdictions and the decision type rather than iterating over the stale list. Claude tells him so, and suggests updating the footprint if similar work is expected.